On her first week at a podcast-editing startup, Sofia inherits a Runway integration with little documentation. Her questions are basic: which account is connected, what projects and models are there, how much credit is left, and what happened to yesterday's job?

Besides its Model Router and avatar tools, the Runway Dev plugin in the Claude marketplace lists seven tools whose names match this kind of orientation:

```
whoami
list_projects
list_models
get_credit_balance
get_task
get_task_routing
get_workflows_setup_guide
```

Her first three questions correspond to `whoami`, then `list_projects` and `list_models`, then `get_credit_balance`. For yesterday's job there are `get_task` and `get_task_routing`; the Runway Dev MCP lets a coding agent read available task error details and inspect recorded task-routing decisions. The last tool, `get_workflows_setup_guide`, relates to Workflows, which the plugin's skills also cover. Sofia needs a Runway Dev account to access these project resources.